"Please continue with chapter nine," types a user of a novel-outlining app, and the backend gets a 400 error in return. The agent runs on Claude Managed Agents (beta) with a session budget, a hard spend ceiling, and the session has just used it up.

The rejection is intended. At or over its budget, a session takes only four events, all of which wrap up work already underway:

- `user.tool_confirmation`
- `user.tool_result`
- `user.custom_tool_result`
- `user.interrupt`

The writer's text arrives as a `user.message`, which would start new work, so the platform refuses it, and the error names the list above. The app should hold on to the text, change or remove the budget with a session update, and send the message once that update is accepted.